**Q: We negotiated custom rate limits for Claude Opus 5.5. Do they apply to Claude Opus 5.6, and can we flip all production traffic at once?**

Yes to the first part. On the Claude API, Claude Opus 5.6 and Claude Opus 5.5 share their rate limits, and custom limits are included in that sharing.

For the second part, go slower if your volume is heavy. Claude Opus 5.6 has a ramp limit of its own, which it doesn't share with Claude Opus 5.5. Your existing rate limits therefore aren't the only constraint on the cutover. Shift heavy traffic to `claude-opus-5-6` gradually instead of moving everything in a single step.